Both web tools are off in the GitHub MCP agent from the Go SDK's Claude Managed Agents example, yet that agent still lists the agent toolset among its `Tools`. The effect comes from the toolset's `Configs`, where web fetch and web search each get an entry that sets `Enabled` to `anthropic.Bool(false)`. For web search, the beta union variant is `OfWebSearch`, holding an `anthropic.BetaManagedAgentsWebSearchToolConfigParams`.

```go
noSearch := anthropic.BetaManagedAgentsAgentToolConfigParamsUnion{
    OfWebSearch: &anthropic.BetaManagedAgentsWebSearchToolConfigParams{Enabled: anthropic.Bool(false)},
}
tool := anthropic.BetaAgentNewParamsToolUnion{
    OfAgentToolset20260401: &anthropic.BetaManagedAgentsAgentToolset20260401Params{
        Configs: []anthropic.BetaManagedAgentsAgentToolConfigParamsUnion{noSearch},
    },
}
```